An engineer assigned to investigate a failure opens the report and sees 480 parts listed as suspect. He needs to know how the writer reached that figure before he can decide where to look.

In Anthropic's Claude for Manufacturing plugin, the `ncr-writeup` skill makes `scope_reasoning` a required field of the nonconformance report. A run-wide cause and a single-part cause point at completely different root causes, and the number alone does not say which was assumed. The skill gives this example of the reasoning:

> "All 480 parts on WO-88201 were machined from LOT-77219 on one setup with no intervening tool change, so the whole lot is suspect until sampled. The 3 found were a first-article recheck, not a full inspection."

An entry like that tells the engineer that a run-wide cause was assumed.